"include line(s) in the root REVIEW.md were skipped on this review" is a message the **Claude Code Review** check run can carry. An include line is a line in the root `REVIEW.md` that names another file to include in the review instructions. In Claude Code's Code Review, the message means the root `REVIEW.md` did apply to the review, while the files named by the skipped lines did not.